**I run the network side for our PA-Series boxes. My understanding is that PanOS MCP can read routing and interface data and also has tools to add or remove static routes. Correct?**

Correct. The Claude marketplace listing for PanOS MCP, the plugin for Palo Alto Networks PA-Series firewalls and Panorama, names both kinds. For network data it lists `get_interfaces`, `get_zones`, `get_routing_table`, `get_arp_table`, `get_vlans`, `get_dhcp_leases` and `get_dns_proxy`. Static routes get three tools of their own: `get_static_routes`, `add_static_route` and `delete_static_route`. Of the tools the listing shows by name, those last two are the ones whose names describe a change rather than a lookup. The listing also says the plugin supports staged commits.